# How to pull one day of artifact activity from the Claude API

An organization that wants to know how many artifacts its members created on a given day can ask the Get Artifact Activity endpoint of the Claude API. The endpoint reports artifact creation for the whole organization, broken out by MIME type and by whether the artifacts have been shared.

**1. Get a key with the right scope.** The endpoint requires an API key that has the `read:analytics` scope. Store it in the `ANTHROPIC_API_KEY` environment variable so that the request can pass it as a bearer token in the `Authorization` header.

**2. Pick the day.** The `date` query parameter names a UTC day in YYYY-MM-DD format, such as `2026-09-01`. It cannot be earlier than 2026-01-01. Data typically becomes available with a 1-day lag, which varies by query, and the figures may be revised by a few percent over the following days.

**3. Send an HTTP GET** to `https://api.anthropic.com/v1/organizations/analytics/artifacts`:

```bash
curl -G https://api.anthropic.com/v1/organizations/analytics/artifacts \
    -H 'anthropic-version: 2026-10-21' \
    -H "Authorization: Bearer $ANTHROPIC_API_KEY" \
    -d 'date=2026-09-01'
```

**4. Read the result.** Success is an HTTP 200 whose JSON body is an object with two top-level fields. The `data` array holds the artifact activity rows, and `next_page` is a pagination cursor. The request above has no `group_by[]` parameter, so the full set of rows arrives in one response and `next_page` is null. Only grouped queries return a cursor to follow.

If the chosen day is too recent, the error message names the latest day that is available, and the same command can be rerun with that date.